**I set `limit=10` on the Claude activity summaries endpoint and still got every day back, with `next_page` null. How do I paginate?**

At present there is nothing to paginate. The Claude API's Get Activity Summaries endpoint, `GET /v1/organizations/analytics/summaries`, currently sends the complete day series in one page, and that series holds 366 entries at most. As a result `next_page` is always null, so you never have a cursor to put in the `page` parameter.

`limit` is a valid parameter, with a range of 1 to 1000 and a default of 100, but it does not yet shorten the series. For fewer rows, narrow the range with `starting_date` and `ending_date`. The endpoint requires a Claude Enterprise plan and a key with the `read:analytics` scope.